**Q: I'm new to the Google Ads by Markifact plugin for Claude and honestly don't know where to begin. Is there any built-in help that explains how it all works?**

Yes. Google Ads by Markifact includes a skill called `getting-started`, which is meant for onboarding or for guidance on the plugin's workflow. It teaches you how to use the Markifact plugin to discover marketing operations and run them, how to select connections and accounts, and how to work with files. It is one of the plugin's three skills, alongside `google-ads` and `google-ads-audit`.